**If I learn how web search works on the Claude API, does that carry over to web fetch, or is each one its own thing?**

Much of it carries over. Web search and web fetch are both server tools, meaning Anthropic runs them rather than your code. Server tools have five mechanics in common:

- the `server_tool_use` block, which records the call in Claude's response
- `pause_turn` continuation, for long-running turns that the API pauses
- turns in which Claude calls a server tool and one of your client tools together
- Zero Data Retention (ZDR) eligibility
- domain filtering

Details such as the result block type belong to the individual tool: web search returns `web_search_tool_result`, and web fetch returns `web_fetch_tool_result`.